Dalia prints t-shirts and wants one Etsy listing where buyers choose a size and a colour and then type the name they want on the back. She is nervous about sending a dozen prices to a live listing without looking them over first.

Variations & Personalization for Etsy, a plugin listed in the Claude marketplace, covers both halves of her job. It sets up variations, meaning sizes, colours and styles, with a price and stock for each combination. It also sets up personalization, meaning text, dropdown and photo upload fields for buyers. Her sizes and colours are variations, and the name is a text field.

The plugin shows the seller the full grid before anything goes to the listing, so Dalia can read each combination's price and stock first. The marketplace page has an "Add to Claude" button.